To turn a finished incident into a reusable lesson, Anthropic's On-Call Kit asks for four things. What happened is one sentence that a fresh reader can follow. Root cause gives the mechanism along with an evidence link. Fix names what resolved the problem and who decided. Gotcha / rule states the lesson itself, which the template describes as the reason the file exists. These four fields sit under this heading:

```
## {{date}} · {{one-line title}} · #{{failure-class-tag}} · {{INC-nnn or thread link}}
```

Together they make up an incident entry in the kit's `lessons.md` log.